A film-school feedback tool lets instructors choose a Claude model from a dropdown. The developer wants to show a "retries declined requests on a backup" badge beside only those models that support it.

The feature is client-side refusal fallback, the beta SDK middleware that retries a response with `stop_reason: "refusal"` on another model. Twelve models are listed as supported:

| Family | Model IDs |
| --- | --- |
| Fable | `claude-fable-5-2`, `claude-fable-5-1`, `claude-fable-5` |
| Mythos | `claude-mythos-5-2`, `claude-mythos-5-1`, `claude-mythos-5` |
| Opus | `claude-opus-5-6`, `claude-opus-5-5`, `claude-opus-5` |
| Sonnet | `claude-sonnet-5-6`, `claude-sonnet-5-5` |
| Haiku | `claude-haiku-5-5` |

The badge goes on dropdown items that match one of these IDs. The middleware's fallback list is a separate matter: it can name any model, although one outside the permitted fallback models answers at the normal price, with no credit.